**We're designing a Claude Managed Agents pipeline as a tree: one top-level workflow, with each branch agent starting its own sub-run. Any depth limit to plan around?**

That tree can't be built, because workflow runs don't nest. A workflow is a program an agent writes to run many agents and combine their results, and a workflow run is one execution of it. Under dynamic workflows (beta, header `managed-agents-2026-04-01`), the agent on the session's primary thread is the only one that starts runs. An agent working in one of a run's threads has no way to start another run.

Have the primary-thread agent start each run instead. A session can start any number of runs over its life, though by default only 10 can be open at the same moment.